**Decision guide: choosing a tool schema for JSON extraction with Claude**

Claude's tool use feature can produce structured JSON when you define a custom tool and let its `input_schema` describe the shape you want back. The Claude Cookbook's extraction recipe of April 3, 2024 (Python, `claude-haiku-5-5`) applies this to sentiment analysis, text classification and characteristic extraction, and each task uses a different kind of schema. The choice depends on how much of the shape you know beforehand.

| What you know in advance | Schema to write | Example tool |
|---|---|---|
| Every field | An object with required properties | `print_sentiment_scores` |
| The layout of each item in a list | A required array of objects | `print_classification` |
| Not the exact object shape | An open-ended object | `print_all_characteristics` |

Known fields call for named properties. The sentiment tool requires `positive_score`, `negative_score` and `neutral_score`, each typed as `number`, with the 0.0 to 1.0 range written into each `description`.

A list of like items calls for an array. The classification tool requires `categories`, and each entry must carry a string `name` and a numeric `score` described as running from 0.0 to 1.0.

When you cannot name the fields ahead of time, leave the object open and explain in the prompt how Claude should fill in the tool:

```python
"input_schema": {"type": "object", "additionalProperties": True}
```

With this last option Claude picks the key names. Given a description of a tall, bearded man with a scar, a deep voice and a leather jacket, `claude-haiku-5-5` chose `height`, `gender`, `facial_hair`, `distinguishing_marks`, `voice` and `clothing`. If your application reads fields by fixed names, declare those names as properties instead.